Someone planning to attend a meeting of the Skills Over MCP Working Group can read the agenda beforehand, because the group posts agendas ahead of time per Model Context Protocol (MCP) meeting policy. The meetings of this group, which maintains the official MCP Skills extension, are listed at meet.modelcontextprotocol.io.